**Q: I'm new to this and just opened the domain template in the Data Analyst plugin's data-context-extractor skill. What am I supposed to put under "Quick Reference" at the top?**

Quick Reference holds three parts. Business Context is 2-3 sentences explaining what the domain covers and its key concepts. Entity Clarification spells out the different meanings of an ambiguous term. Standard Filters gives a SQL WHERE clause that queries in that domain should always apply. In Anthropic's template, the filter placeholder is introduced with "For [domain] queries, always:" and looks like this:

```sql
WHERE [STANDARD_FILTER_1]
  AND [STANDARD_FILTER_2]
```

Replace the two bracketed conditions with the filters your domain needs.